**Q: I inherited a service that calls `claude-mythos-5`, and the previous owner's notes say "already on the latest Mythos." Can I trust that?**

Those notes are out of date. The current Mythos model is Claude Mythos 5.2, and `claude-mythos-5` is the ID of the earlier Claude Mythos 5. Anthropic publishes a migration guide that explains what changes when you move from Claude Mythos 5 to Claude Mythos 5.2: https://platform.claude.com/docs/en/models/fable-5-2/migration-guide#migrating-from-claude-mythos-5-to-claude-mythos-5-2. The service isn't calling a retired model, though. Claude Mythos 5 has the status Active (verification required) and won't be retired sooner than June 9, 2027, which leaves time to read the guide and plan the change.